What a person can see or do in Windmill from a Claude conversation depends on that person's Windmill role and permissions. Whether the request is to query feedback, update an employee or send a pulse survey, the same role and permissions are respected. This condition holds for all access made through the Windmill HR connector listed in the Claude marketplace.